Code that alters the `system` prompt, `tools`, or earlier messages of a Claude API conversation invalidates later `thinking` blocks under preserved thinking. Replacement patterns for such edits are described in "Change tools or instructions without failing the prefix check". Claude Code can apply them for you, swapping in the pattern that matches each edit and measuring again after each swap. That process is the Fix step of `/claude-api preserved-thinking-migration`, a subcommand of the `claude-api` skill.